**Q: I'm building an MCP server that adds tools and prompts on the fly. I assumed users of Claude Code must reconnect to see the new ones. True?**

Not in an interactive terminal session. A Model Context Protocol (MCP) server is allowed to change its tools, prompts, or resources while connected and announce the change with a `list_changed` notification. When Claude Code receives one in an interactive terminal session, it fetches the updated list from your server, and nobody has to reconnect.

The behavior is narrower elsewhere. In non-interactive mode with the `-p` flag, and in Agent SDK sessions, Claude Code refreshes only the tool list on these notifications. New tools get picked up there, but a `list_changed` notification doesn't refresh prompts or resources.